**The "Conversation not found" message in Claude Team and Enterprise**

"Conversation not found. The requested conversation either doesn't exist or you don't have permission to access it." Remaining members of a Claude Team or Enterprise organization see this message when they try to open a shared chat URL after the user who created the chat has been removed. It reflects the rule that a removed user's chats, including chat snapshots shared with the organization, are no longer accessible to the members who remain.